**`latest_version_id` in the create-plugin response**

`latest_version_id`, as returned by `POST /v1/organizations/plugins` in the Claude Enterprise Plugins API, identifies the build that was just uploaded to create the plugin. That first build becomes the served version, meaning the version members are given. A release pipeline treats it as the version it wants served and stores the ID, because the remaining setup steps, checking the content scan and pinning the plugin, both act on that version.